Sometimes the API route to a customer-linked workspace has to be replaced by the Console route. A company on Claude Platform may send a create-workspace call through the Admin API for a customer's Amazon S3 or Google Cloud Storage bucket under Enterprise Frontier Safeguards and be directed elsewhere by the response. The fallback is to build the workspace from the Claude Console's Workspaces page. The response value that triggers this handoff is `baa_confirmation_required`.